A wealth adviser is studying a retail chain that plans to open many new stores while keeping its existing ones in good repair. She wants the forecast to show how much investment goes to each purpose.

The `dcf-model` skill, which Anthropic publishes in the model-builder plugin of its financial-services GitHub repository, splits capital expenditure (CapEx) into two kinds for discounted cash flow (DCF) modeling. Maintenance CapEx sustains current operations and runs at about 2-3% of revenue. Growth CapEx supports expansion and adds another 2-5% of revenue. The skill says that total CapEx should align with the company's growth strategy. For the adviser's chain, upkeep of existing stores falls under maintenance and new openings fall under growth, so the total has to be consistent with the expansion plan. That total is subtracted when the skill builds unlevered free cash flow.